A veterinary scheduling service routes chats to different Claude models and wants one piece of history-handling code for all of them. The team's worry is that clinic rules and tools change while conversations are open.

Preserved thinking sets the pattern to build on. With it, editing the system prompt, the tools, or an earlier message can invalidate the thinking that follows, so updates are appended at the end of the conversation and kept there. The feature is stable on nine models:

- `claude-fable-5-2`
- `claude-fable-5-1`
- `claude-mythos-5-2`
- `claude-mythos-5-1`
- `claude-opus-5-6`
- `claude-opus-5-5`
- `claude-sonnet-5-6`
- `claude-sonnet-5-5`
- `claude-haiku-5-5`

For any model on that list, the service resends everything it sent before without edits and puts new clinic information last. A request that alters earlier content fails the prefix check and can get a 400 error.